**The `@` escape and which quotes decide it**

The `@` escape in `ant`, the Claude API's CLI, sends a string with a leading `@` as text where it would otherwise be read as a file path. It applies in stdin documents and in structured flag values such as `--message`. The quoting inside the YAML or JSON selects the form, and the shell's quotes play no part:

```yaml
text: \@username       # YAML, no quotes
text: '\@username'     # YAML, single quotes
text: "\\@username"    # YAML or JSON, double quotes
```